The README of Anthropic's learning-output-style plugin shows a contribution request through a made-up example interaction. Claude says it has set up authentication middleware, calls session timeout behavior "a security vs. UX trade-off," and asks the user to implement the `handleSessionTimeout()` function in `auth/middleware.ts`. It then adds: "auto-extending improves UX but may leave sessions open longer; hard timeouts are more secure but might frustrate active users." The user responds by writing 5-10 lines implementing the preferred approach.